**Q: Does Claude only look at my Outlook calendar, or can it RSVP and reschedule too?**

It can do both when your organization has enabled write tools for the Microsoft 365 connector. Four calendar write tools are available, and all of them require the `Calendars.ReadWrite` permission. `outlook_create_event` creates a calendar event, `outlook_update_event` changes an existing one, and `outlook_delete_event` deletes one. For RSVPs, `outlook_respond_to_event` accepts, declines, or tentatively accepts an invitation.

Looking at the calendar is a different permission. Searching events needs only `Calendars.Read`, or `Calendars.Read.Shared` for shared calendars.